A developer runs a code migration agent that works through a repository over many steps. They want the whole job to aim for a certain number of tokens, and so far they add a sentence to each prompt asking Claude to keep things short.

Task budgets fit this goal. A task budget is a token budget that covers a full agentic loop, meaning the entire sequence of steps an agent takes to finish a task. It is set in the Messages API with the parameter `output_config.task_budget`, that is, the `task_budget` field inside `output_config`.

The budget is advisory, so the migration team should treat it as guidance for the run and not rely on it as a hard cutoff. It also differs in scope from `max_tokens`. That limit ends an individual response, reported as `stop_reason` `max_tokens`, while the task budget spans the loop as a whole.